A team may want to standardize how Claude works across its organization. A developer may want Claude to stick to specific workflows consistently, and a power user may likewise want Claude to follow particular workflows. These three groups are the intended readers of Anthropic's guide to skills (instruction folders that teach Claude tasks), titled "The Complete Guide to Building Skills for Claude."